A service without native Claude support can still be connected to Claude through an API integration. Files raise a related need: Claude may have to access a local filesystem, or read from Google Drive and write back to it. Both situations appear in Anthropic's December 19, 2025 guidance on skills and MCP as cases that call for a Model Context Protocol (MCP) server, the component that gives Claude access to outside systems.